Priya, a construction project coordinator, spends Monday mornings pasting notes into a blank slide file and retyping the same points into a status write-up. She already talks through the week's issues with Claude, then rebuilds everything by hand.

Those deliverables can start as Claude artifacts, outputs that take shape in a dedicated window beside the conversation. A status doc fits Claude Docs, a team deck fits Claude Slides, and a one-pager fits Claude Design. All three need a paid plan, and on Team and Enterprise her admin must have them turned on.

She should ask for the deliverable itself, for example "Turn these site notes into a five-slide deck for my team meeting," or pick a design, slides or a doc from the composer's Output menu. Claude uses the files and conversation she has already shared, and she can follow with "make a one-pager from this deck."